**So in the Zoom plugin's Team Chat flow, the LLM just writes a reply and nothing actually gets done in Zoom, right?**

No, the recommended flow includes actions too. In the LLM integration flow for Zoom Team Chat recommended by the team-chat skill of the partner-built Zoom plugin (GitHub repository anthropics/knowledge-work-plugins), the large language model's job is to classify the user's message by intent, meaning what the user wants. The intents named are meeting actions, help and status. After that classification, the backend executes safe actions, with creating or listing meetings given as the examples. A structured response goes back to Team Chat as the final step, after those backend actions.